**Leaving only self-hosted choices in the Claude Code environment picker**

An organization that runs its own Claude Code runners (self-hosted environments, a Team and Enterprise public beta) may want the picker to offer nothing else. The way to get there is to hide the Anthropic-hosted environments, a change that takes effect organization-wide and that an Owner makes. The control is found at claude.ai/admin-settings/cloud-environments, the **Cloud environments** page.